Priya has just become the IT lead at a logistics startup. Walking past desks, she notices that each engineer has wired Claude Code to a different mix of outside tools, and nobody asked her first. She wonders whether something is misconfigured.

Nothing is. By default, anyone running Claude Code can connect any MCP server they choose, MCP being the open standard Claude Code uses to connect to external tools. As an administrator, Priya can change that with managed MCP configuration. Her options run from deploying a fixed, approved set of servers to disabling MCP entirely, and she can also provide servers to every user. The restrictions cover the servers Claude Code loads itself, including the claude.ai connectors it fetches. Connectors in cloud and desktop app sessions have their own controls, which she should look at separately.